A 3D model assembled across 339 incremental construction states is the output of a process that begins with research: Claude gathers schematics, construction documents, photographs and diagrams about a chosen historical building and builds the model from them. The platform that works this way is Tekton, which Holly Tang and Austin Burgess built and which earned first place at the Claude Opus 4.8 Build Day hackathon held by Anthropic in June 2026.